**We run Claude Platform on AWS. Can I reuse the api.anthropic.com curl command with a bearer key to fetch a workspace?**

On Claude Platform on AWS, Get Workspace has its own host and authentication. The request goes to `aws-external-anthropic.$AWS_REGION.api.aws` and is signed with AWS SigV4 (Signature Version 4) using your AWS credentials:

```bash
curl https://aws-external-anthropic.$AWS_REGION.api.aws/v1/organizations/workspaces/$WORKSPACE_ID \
    -H 'anthropic-version: 2026-10-21' \
    --aws-sigv4 "aws:amz:$AWS_REGION:aws-external-anthropic" \
    --user "$AWS_ACCESS_KEY_ID:$AWS_SECRET_ACCESS_KEY" \
    -H "x-amz-security-token: $AWS_SESSION_TOKEN" \
    -H "anthropic-workspace-id: $ANTHROPIC_AWS_WORKSPACE_ID"
```

The `--aws-sigv4` option names the region and `aws-external-anthropic`, `--user` supplies the access key ID and secret, and `x-amz-security-token` carries the session token. Two workspace variables appear: `$WORKSPACE_ID` in the path identifies the Workspace to retrieve, while `$ANTHROPIC_AWS_WORKSPACE_ID` fills the `anthropic-workspace-id` header.